Oskar asked an LLM to improve his travel-booking Agent Skill's `description`, pasting in every failed test prompt he had, including those from the batch he had reserved for checking. That undid the purpose of reserving them.

The optimization loop for a skill description uses a train set, which guides changes, and a validation set, which checks whether they generalize:

1. Evaluate the current description on both sets.
2. Identify failures in the train set: should-trigger queries that missed, and should-not-trigger queries that fired.
3. Revise the description.
4. Repeat until all train queries pass or meaningful improvement stops.

Only train failures may steer the revision. Validation results stay out of it whether Oskar rewrites the text himself or prompts an LLM, so his next prompt contains train failures alone.